An engineer reviewing a codebase for a furniture marketplace wants to know which parts of the seller-facing assistant are common code and which belong to that assistant alone. He also wonders how text written by sellers and buyers reaches the model. In the anthropics/commerce-agents repository, the reference merchant agent shares the mechanisms in `commerce_common/`, which is the directory `commerce-common/commerce_common/`. Its prompt, tools, gates and executor are its own, so those four are the merchant-specific pieces for him to read.

As for incoming text, every tool result comes back inside `MERCHANT_FENCE`, defined in `merchant_agent/fencing.py` under `merchant-agent/core/`. On a marketplace, many sellers' content goes through that one fence, with no per-seller label and no seller whose text escapes it. Buyer and seller messages likewise reach the model as fenced material.